**Writing the footnotes for a spend-by-project dashboard**

A dashboard built on a Usage and Cost Analytics API report grouped by project and project tag will show spend with no project ID and no tag value. The feature is in beta (header `analytics-usage-cost-2026-08-24`). Footnotes like these answer readers' questions before they're asked.

**Footnote 1, on the "No project" line.** "Includes usage outside any project, whether or not its chat or session is tagged, and usage from products that don't record a project. Also includes part of the cost of each claude.ai Research run. The messages in that chat are counted under its project."

**Footnote 2, on older periods.** "Most usage from before reporting by project became available to our organization has no project. Some usage that had no project assigned when it happened is listed here as well, although its session has a project."

**Footnote 3, on the grand total.** "The total comes from the same request with the group-by values left out. It may differ from the sum of the rows in the last few decimal places because of rounding."

**Footnote 4, on recent edits.** "If a project tag was changed recently and the project shows its previous value or no value, check again later."

Two build decisions follow from these notes. Don't drop the blank rows to tidy the chart: when rows fall noticeably short of the total, the first check is whether the rows with no project or no tag value were added. And if readers want a view of untagged spend, back it with a request that filters for usage with no value, which lists only the rows that lack a tag value.